**Changing the proxy's log level, allowed IPs or upstream TLS**

To adjust the proxy in a Claude Platform MCP tunnel (research preview) installed with Anthropic's Helm chart, edit `values.yaml`, because one block of values is handed through to the proxy's configuration file. A different log level goes in `log_level`, permitted upstream addresses in `upstream.allowed_ips`, and upstream TLS settings in `upstream.tls`. All three sit under that block, which is `gateway.config.*`. An attempt to change the listen address or certificate paths there does nothing, because the chart supplies `listen_addr`, `tls.cert_file` and `tls.key_file` every time.